Whether thinking in kept turns (the turns sent after a compaction block) is still valid cannot be read from the summary that the Claude API returns. The evidence appears one step later, when the block and the kept turns are first sent back with a new user message. Use a model that checks returned thinking, Claude Fable 5.1 for example, send both beta headers (`compact-2026-09-04` and `thinking-binding-controls-2026-08-01`), and set `prefix_mismatch_behavior` to `"error"`. If that request returns status 200 and nothing was failed or dropped, the field that shows it is `input_transformations`, which will hold no entries.